**New to this: how do I add someone to our Claude Enterprise org from code, and can I choose their role and how long the invitation lasts?**

Call the Admin API endpoint `POST /v1/organizations/invites` on `https://api.anthropic.com`. It emails the person an invitation to join your Claude Enterprise (claude.ai) organization and responds with the invite object.

You do pick the role, from two values: `role` has to be `user` or `managed`. The expiry is assigned by the server and comes back in the `expires_at` field, so read it from the response. In the Python SDK:

```python
client = anthropic.Anthropic()

invite = client.organization.invites.create(
    email="newhire@example.com",
    role="managed",
)
print(f"expires_at: {invite.expires_at}")
```

The call needs an Enterprise Admin API key with `write:members`, and this `managed` example also needs `write:rbac_groups`.